When a trial uncovers a risk it did not anticipate, several responses might need consideration. Previously enrolled participants can receive additional information about the newly recognized risks, and the informed consent documents can be revised to describe them. Enrollment of new participants can be suspended or study procedures for enrolled participants halted. Extra safety monitoring procedures and changed inclusion or exclusion criteria are further options. FDA-Clinical-Protocol-Template.md, in the clinical-trial-protocol skill of anthropics/healthcare, offers these as example corrective actions under 8.4.1, Definition of Unanticipated Problems (UP).